A platform engineer named Tomasz typed a new setting into his repository's sign-off rules from memory. The GitHub check on his pull request answered with "no key of this name is read at this place", and he couldn't tell whether he had mistyped the word or put it somewhere wrong.

Either cause can produce that message. It comes from Claude Approvals, the pull request check that reports who still has to approve, when it refuses a policy file such as `.claude/approvals.yml`. The policy file has top-level keys and rule keys, and the fix covers two things. Tomasz first compares the spelling of his key with the top-level keys and rule keys in the Claude Approvals policy file reference. He then checks its level, meaning whether the key belongs at the top of the file or inside a rule. Until he corrects it, this single refusal leaves the entire policy file unusable.